# Why Unchanged Zoom Contact Center Code Can Stop Working

The partner-built Zoom plugin in Anthropic's knowledge-work-plugins GitHub repository is a Claude plugin for planning, building and debugging Zoom integrations. Its Contact Center skill includes a reference file, `versioning-and-compatibility.md`, that explains how an integration can break over time.

The first cause is minimum version enforcement. According to the reference, Zoom enforces minimum versions of its SDKs (software development kits) every quarter, and it gives advance notice of each enforcement window. An application built on an older SDK can therefore stop functioning in production even though nobody has touched its code.

The second cause is drift, meaning that descriptions and examples of the API no longer match one another. Four patterns are known:

- The shape of an API differs between the docs and the generated references.
- Legacy snippets still show old method signatures.
- Events are named or styled differently from one product surface to another.
- Deprecated callbacks are preserved for backward compatibility, while newer signatures have replaced them.

The reference also sets out a practical policy in three parts. A team should record the SDK version in runtime telemetry, so that the version actually running is known. It should upgrade on a scheduled cadence. It should also validate its critical flows on every release.

These parts fit the quarterly enforcement cycle. Telemetry shows which SDK version is deployed when Zoom announces an enforcement window, and a regular upgrade schedule moves the application off older versions that may stop working.